**We call Claude through Amazon Bedrock today. Would moving to Claude Platform on AWS get us new models and betas any sooner?**

In most cases, yes. Claude Platform on AWS is the Anthropic-operated offering that you access through your AWS account, and it typically gets new models and features on the same day as the first-party Claude API. Bedrock follows the Amazon Bedrock release schedule. The word "typically" matters, because some feature limitations apply on Claude Platform on AWS, and you should check them for any feature you depend on.

You also get more of the Claude API's beta features after migrating. You turn those on by sending the `anthropic-beta` header with your request, and the platform's feature limitations are worth checking for betas too.